Tomasz, a cloud engineer, is connecting Claude Code to his company's Claude Platform on AWS account. He needs to tell each request which workspace it belongs to, and he would rather authenticate with a key than with AWS request signing.

Two Claude Code environment variables cover these needs. `ANTHROPIC_AWS_WORKSPACE_ID` is required for Claude Platform on AWS, and Claude Code sends it on every request as the `anthropic-workspace-id` header. `ANTHROPIC_AWS_API_KEY` holds a workspace API key, which Tomasz generates in the AWS Console. That key goes out as `x-api-key`.

```bash
export ANTHROPIC_AWS_WORKSPACE_ID="your-workspace-id"
export ANTHROPIC_AWS_API_KEY="your-workspace-api-key"
```

The key takes precedence over AWS SigV4, the AWS request-signing method, so with both available, the key wins. The workspace ID is required for Claude Platform on AWS whichever way Tomasz authenticates.